**Q: My meeting notes are a mess of half-sentences, and I always forget to follow up with people. Anything in the Agent SDK workshop for that?**

Try the Meeting debrief idea from Anthropic's Agent SDK workshop (anthropics/agent-sdk-workshop). It turns rough meeting notes into two things: action items and follow-up emails.

The agent works with the tool library that the workshop already provides. From that library it uses the `knowledge` and `schedule` tool categories. The workshop assigns it two sub-agents, `summarizer` and `writer`, the same pair that the Release notes writer idea uses to turn a changelog into human-readable notes.